A bike-repair assistant needs two live cues on one screen: a spinner when the agent begins thinking, and text that grows as the answer is written. Its developer tested each cue alone and wants both on a single connection to Claude Managed Agents.

Event deltas (beta, header `managed-agents-2026-04-01`) are requested with the `event_deltas[]` query parameter, repeated once for each event type to preview. The two accepted values are `agent.message` and `agent.thinking`:

```text
GET /v1/sessions/{session_id}/events/stream?event_deltas%5B%5D=agent.message&event_deltas%5B%5D=agent.thinking
```

Here the brackets are percent-encoded as `%5B%5D`. That matters in a shell, where `[]` is a glob pattern, and quoting the whole URL is the other way to handle it. The opt-in covers that stream connection only, so any other connection the app opens needs the parameter too. For `agent.thinking`, the preview is just an `event_start`, which is enough to start the spinner.